**What's the risk if our forward proxy inspects every MCP tunnel connection?**

*Our network team likes to decrypt everything, no exceptions. Before I agree for the Claude Enterprise MCP tunnel, what would their proxy be able to see, and is there cleanup I should do afterwards?*

Intercepting TLS already lets the forward proxy read the setup token. With all connections inspected, it can read two more things: the connect token and your tunnel hostnames.

The combination is the danger. Anyone who holds the setup token together with the connect token can impersonate the tunnel stack's own proxy, `mcp-proxy`. For that reason, revoke the setup token once setup is complete.